Service manuals at an appliance manufacturer run to dozens of pages, and the drafts that a Python job requests from Claude keep ending mid-paragraph. The engineer wants the opening call set up so that a cut-off draft can be continued.

That opening call has to enable Resumable Messages, a beta feature on the Claude API that lets a long response pause and finish in a later request. It needs the beta header `resumption-2026-10-08` and the body field `"resumption": {"type": "enabled"}`. It carries no token, because a resumption token only comes back with a paused response.

```python
import anthropic

client = anthropic.Anthropic()

with client.beta.messages.stream(
    model="claude-opus-5-6",
    max_tokens=32768,
    messages=[{"role": "user", "content": "Write a full service manual for a dishwasher."}],
    resumption={"type": "enabled"},
    betas=["resumption-2026-10-08"],
) as stream:
    response = stream.get_final_message()

print(response.stop_details)
```

The Python SDK call streams with `claude-opus-5-6`, and `stream.get_final_message()` returns the response to inspect. A short response might not get a token.